`print_summary` is the tool in the article summarization example of the April 2024 Claude Cookbook recipe "Extracting structured JSON using Claude and tool use". Its `input_schema` defines five properties: `author` (string), `topics` (array of strings), `summary` (string), `coherence` (integer, 0-100 inclusive) and `persuasion` (number, 0.0-1.0 inclusive). Once Claude's tool input is stored in `json_summary`, the Python code prints it with two-space indentation:

```python
print(json.dumps(json_summary, indent=2))
```